**Transparency log leaf version 0x01: which fields?**

Eleven, all of them required. Version `0x01` of the leaf format in Anthropic's Access Transparency transparency log (beta, Claude Compliance API) has no optional field. A leaf is the log entry built from one event.

Nine fields are top-level values:

- `id`, `type`, `created_at`, `accessed_at`
- `organization_id`, `organization_uuid`, `workspace_id`
- `accessor_department`, `reason_code`

The other two are objects with nested keys:

- `actor`, holding `type` and `email_address`
- `resource_details`, holding `type`, `id`, and `parent`

Count `actor` and `resource_details` as one field each and the total is 11. Note that `organization_uuid` is in the set while `workspace_uuid` is not, even though the Activity Feed can serve both on the same event.